Sandbox mode for command execution is off by default in the Python Agent SDK's sandbox settings. Using it takes a platform that supports the sandbox and, on Linux, tools like `bubblewrap` and `socat`. The switch itself is the `enabled` key of `SandboxSettings`, changed from `False` to `True`. Pairing it with `"failIfUnavailable": True` stops the run when the startup check fails, where the default would continue unsandboxed.

```python
sandbox_settings = {"enabled": True, "failIfUnavailable": True}
```